**Q: My finance lead asked why we'd bother adding the Grasshopper Bank connector to Claude. What benefits does it actually claim?**

The Claude marketplace listing for the Grasshopper Bank connector claims three benefits. It says the connector accelerates routine analysis, supports financial decisions and gives deeper visibility into your banking operations. These are the listing's own claims, and it offers no figures or measurements alongside them. The mechanism is an MCP server, built for Grasshopper Bank customers, that connects Claude to banking data such as account information and transactions. Customers can then query balances, analyze spending patterns, retrieve transaction history and surface financial trends in natural language.